On her first day with a logistics team, Priyanka cloned the team's GitLab project onto a new laptop and made a small change. She tried to have the merge request opened for her and was stopped by a notice about signing in.

She was using `/ship`, the Claude Code command that opens a pull request or merge request on GitHub, GitLab, Bitbucket, or Azure DevOps, after which Claude reviews the change and keeps working on the request. On GitLab, Bitbucket, or Azure DevOps, `/ship` can print a message about signing in. It can begin in either of these ways:

```
Sign in to GitLab so
git gave Claude Code no sign-in for
```

The remedy is to read the rest of the message and follow any steps that it lists. A colleague whose repository lives on Bitbucket or Azure DevOps handles a sign-in message the same way.